A construction project has closed, and Gabriel, the firm's IT administrator, wants its Slack channel disconnected from the project's set of Claude tools. He sent the removal request, wasn't sure it had gone through, sent it again, and got an error.

He was calling Detach Bundle in the beta Organization API. It detaches a Claude Tag Bundle, which holds Plugins, repositories, credentials, and domains, from a Slack channel or a Slack workspace:

```
DELETE /v1/organizations/claude_tag/bundles/{bundle_id}/targets/{target_id}
```

Here `target_id` identifies the Bundle Target, which represents that attachment. A repeated detach returns 404, so the error on Gabriel's second request is what he would see after a first request that worked. To confirm, he can call List Bundle Targets, which lists the organization-owned channels and workspaces that the Bundle is attached to:

```
GET /v1/organizations/claude_tag/bundles/{bundle_id}/targets
```